**Q: I've been finishing audiobooks faster than I can find new ones. Is there any way to get Claude to suggest something from Audible, even if all I know is the kind of mood I'm in?**

Yes. The Claude marketplace lists an Audible connector that can be added to Claude, and its purpose is to provide audiobook recommendations and previews from Audible. A specific title or author isn't needed to get started. The listing invites requests by genre, by mood, by topic "or anything else that comes to mind," so describing a mood is a supported way to ask. The listing's one-line summary of the connector is "Ask for audiobook recommendations & preview audiobooks," and it offers an "Add to Claude" link for setting it up.